**Calling off a watch before its time is up**

Owen is on call for a ticketing website. His operations agent, written with the TypeScript Agent SDK, has been keeping watch in the background during a deploy. The deploy finished cleanly after a few minutes, and he wants the watch cancelled now rather than waiting for it to time out.

The `Monitor` tool returns a `MonitorOutput`. Its `taskId` is the background task ID of the running monitor, and `timeoutMs` is its timeout. Using that ID with the `TaskStop` tool cancels the watch early, so Owen's app saves `taskId` when the monitor starts. The optional `endsWithFinalResponse` field is `true` when the monitor stops at the calling subagent's final response, which the app records too.

```typescript
import type { MonitorOutput } from "@anthropic-ai/claude-agent-sdk/sdk-tools";

function remember(out: MonitorOutput) {
  return {
    idForTaskStop: out.taskId,
    timeoutMs: out.timeoutMs,
    endsWithSubagent: out.endsWithFinalResponse === true,
  };
}
```